# Test plan: checking a Linked billing credentials writer in Python

With Linked billing (Claude Platform OAuth, beta), an agent in a sandbox can read a customer's OAuth access token from a file. This is the function under test, and it must run in the sandbox as the agent's user:

```python
import json
import os
import tempfile
from pathlib import Path


def write_credentials_file(
    config_dir: Path, profile: str, token: str, expires_at: int
) -> None:
    credentials_dir = config_dir / "credentials"
    credentials_dir.mkdir(mode=0o700, parents=True, exist_ok=True)
    body = {"type": "oauth_token", "access_token": token, "expires_at": expires_at}
    handle, temporary_path = tempfile.mkstemp(dir=credentials_dir)  # mode 0600
    with os.fdopen(handle, "w") as temporary_file:
        json.dump(body, temporary_file)
    os.replace(temporary_path, credentials_dir / f"{profile}.json")
```

Run each case against a fresh `config_dir`.

| Case | Action | Expected result |
|---|---|---|
| Location | Call it with `profile="acme"` | `credentials/acme.json` exists under `config_dir` |
| Directory mode | Inspect `credentials` | `0700` |
| File mode | Inspect `acme.json` | `0600` |
| Contents | Parse the JSON | `type` is `"oauth_token"`, and `access_token` and `expires_at` match the arguments |
| Repeat write | Call it again with a new token | No error, because of `exist_ok=True`, and the file holds the new token |
| Concurrent read | Parse the file in a loop during many writes | Every read is a complete file |

The concurrent case checks the reason for the temporary file. The function fills a new file first and then renames it over the old one with `os.replace`, so the agent never sees half a file. A version that opens `acme.json` and overwrites it in place loses that property.

One rule needs a test on the caller, because the function does not enforce it. The token being written must have more than 30 seconds left before its `expires_at`. Give the caller a token with 20 seconds remaining and confirm that it writes nothing.